Who should press submit? A landscaping franchise has three candidates for its crew-dispatch assistant on Claude Platform: a freelancer with an individual account, an IT lead who administers the main organization only, and an operations engineer who administers both that organization and a second one already linked on Anthropic's application site.

For Enterprise Frontier Safeguards (EFS, in beta), the freelancer is out, because an individual account can't apply. The IT lead falls short too. On Claude Platform, the applicant needs the Organization Admin role in the organization that applies and also in each organization already linked to it in the Verification Portal. That leaves the operations engineer, provided she signs in with a work email address on the company's domain. The IT lead would qualify after gaining Organization Admin in the linked organization.